**In my PHP chat app, should `BetaFallbackState` be created fresh for every message the user sends to Claude?**

No, its lifetime is the conversation. `BetaFallbackState` accompanies `RefusalFallbackMiddleware`, the PHP SDK's client-side mechanism that retries refused `->beta->messages` calls on providers without server-side fallback support. Create a single instance for each conversation:

```php
use Anthropic\Lib\Middleware\BetaFallbackState;

$state = new BetaFallbackState();
```

Then hand it to the SDK under the `'fallbackState'` key:

```php
requestOptions: ['fallbackState' => $state]
```

A user's second and tenth messages in the same chat use that same `$state`, and a new chat gets a new one. On `MantleClient` and `Foundry\Client`, you write the refusal retry yourself.